A plumbing contractor is preparing payroll with Claude for the very first time. There is no pay history loaded, no schedule and no written policy, so she doubts a forgotten clock-out could be spotted at all.

One check in the payroll-prep skill of Anthropic's Small Business plugin is built for this case: any single shift over 12 hours is flagged, even on the first run with nothing on file. The skill's rules explain that every other hours check needs a baseline, a schedule or a stated policy to compare against. On a first run those stay silent, and a 19-hour shift would pass straight into a paycheck.

The sample flag reads: "Marcus shows a 19-hour shift Tuesday, 5:10 AM to 12:20 AM. This is your first run so I have nothing to compare it against — real long day, or a punch he forgot to close?"